**Q: I've written plenty of Java, so my first thought on streaming from Claude's tool runner is cleanup. What do I get back, and who closes it?**

You close it. In the Java SDK, `BetaToolRunner` is the beta helper that runs your tools and manages the loop with Claude, and `runner.streaming()` gives you one `StreamResponse<BetaRawMessageStreamEvent>` for each turn. Every one of those needs closing after use, which try-with-resources handles. `calculateSum` is a tool you defined earlier.

```java
AnthropicClient client = AnthropicOkHttpClient.fromEnv();

BetaToolRunner runner = client.beta()
    .messages()
    .toolRunner(MessageCreateParams.builder()
        .model(Model.CLAUDE_OPUS_5_6)
        .maxTokens(1024)
        .addUserMessage("What is 15 + 27?")
        .addTool(calculateSum)
        .build());

for (StreamResponse<BetaRawMessageStreamEvent> stream : runner.streaming()) {
    try (stream) {
        stream.stream().forEach(event -> IO.println("event: " + event));
    }
}
```